**Q: Where do the figures for the payroll journal entry come from? I run payroll by hand some months.**

It depends on how the run was done. The payroll-prep skill, part of Anthropic's small-business plugin, tells Claude to pull the final figures from the payroll provider wherever that is possible. For the months when you run payroll manually, the skill has Claude ask you to confirm two things before anything is posted to the ledger: the final gross amount and the final tax amounts. In both cases the entry is built from final numbers, since the skill's Books Sync reference has the books synced only after a run is submitted, not from the proposed version.